During a login outage, several engineers at a construction company ended up working in free personal Claude accounts without noticing. Their administrator had been emailing reminders to use the company workspace and wanted something more dependable.

The setting for this is "Restrict organization creation," found in the organization's Identity and access settings. When SCIM provisioning and Ping Identity single sign-on send Claude different emails for the same person, Claude cannot match the login to a seat. If organization creation is not restricted, that person bypasses the organization entirely and lands on a free personal account. Enabling the setting prevents future occurrences. Free accounts that already exist still have to be removed by Claude's Support team. The mismatch itself concerns Enterprise plans and Console organizations using SCIM provisioning.